Suppose you know a web page describes a certain configuration option, but Claude, working in Claude Code, says the page never mentions it. Two requests address this. One is a second fetch in which you name the option, so that Claude knows what to look for when it uses WebFetch. The other gets the raw page: have Claude pass the URL to `curl` by way of the Bash tool.